Connectors let Claude work directly with your systems. During setup of the on-brand content workflow in Claude Cowork, you add one connector for each tool you want Claude to use. Permissions and access stay under your control. Claude Academy places this step, "Connect your tools," between trying the Marketing plugin and setting the working folder.